**Who owns what: the split between Claude and your application in computer use**

Computer use gives Claude screenshot, mouse and keyboard control of a desktop. On the Claude API it is declared with a single `{"type": "computer_toolset_20260801"}` entry in `tools`, which provides 17 member tools such as `screenshot`, `left_click` and `type`. It is a client toolset, meaning that the application runs every call, and it isn't currently available in Claude Managed Agents. The table assumes a supported model such as Claude Opus 5.5 and an application that handles the tool calls itself.

| Piece | Owner | Detail |
| --- | --- | --- |
| Input schema | Claude's model | Built in. You don't send one, and you can't change it. |
| Display | Application | An existing display, or a virtual one, typically Xvfb (X Virtual Framebuffer) or similar technology. |
| Action handlers | Application | Functions that carry out each action Claude might request. |
| Tool-call processing | Application | Finds the calls in a response, runs them and builds the results. |
| Agent loop | Application | Sends results back and repeats. |

The display comes first in the build order, since it is the thing Claude interacts with.

Tool-call processing starts with recognizing which blocks are yours to run. In Python, a block in `response.content` belongs to the toolset when both of these fields match:

```python
block.type == "tool_use" and block.toolset_name == "computer"
```

Ignoring every other block is safe only while the computer toolset is the one tool declared. Once another tool joins the `tools` array, its calls have to be routed at that same check.

The loop belongs to the application, but the response tells it when to finish. As long as a response holds member tool calls, the application runs them and returns their results. A response with none ends the loop.